GDPR, HIPAA, ISO 27001 and SOC 2 are the four regulations and standards with which one Claude Code database plugin is compliant, according to its own listing in the Claude plugin marketplace. That listing also names OAuth in describing support for enterprise-grade security. The plugin making these claims is Prisma, the Model Context Protocol (MCP) integration for managing Postgres databases.